**Worked example: editing a draft earnings update**

Suppose a draft earnings update, a report on a company's quarterly results, is being revised against the checklists in the best-practices reference of the earnings-analysis skill, found in Anthropic's anthropics/financial-services repository.

*The opening line reads "Strong revenue".* The writing style checklist wants numbers first, and its own model sentence is "Revenue grew 15% to $1.2B". A phrase such as "strong performance" counts as vague language when no quantity accompanies it.

*A comparison is spelled out as "versus".* It becomes "vs."

*Several paragraphs explain what the company does.* They are cut, because the report should concentrate on what is new instead of rehashing company basics, and should be direct and concise throughout.

*A casual aside appears, and one metric goes by two names.* Both fail the professional standards, which ask for an institutional tone, no informal language, consistent terminology from start to finish and proper financial notation.

*A forecast year is labeled with an "A".* Under the factual accuracy checks, "A" is reserved for actual results and "E" for estimates, so the label changes to "E". The same pass looks for typos in the ticker symbol and company name, checks that dates are current and accurate, and confirms the quarter and year references.

*The beat is measured against a consensus figure taken after the results came out.* Consensus estimates are the analyst expectations used as the benchmark, and the timeliness checklist requires them to be pre-earnings. The post-earnings number is replaced.